**Is changing only top_k safe for the watermark?**

*My understanding is that temperature is the only parameter that interferes with Claude's text watermark. On Claude Haiku 4.5 I leave temperature alone and just customize top_k, so I'm fine, right?*

Not reliably. On Claude Haiku 4.5, setting any one of `temperature`, `top_p`, or `top_k` to a non-default value means the output might not carry Anthropic's text watermark, the mark on text from supported Claude models. Your custom `top_k` is enough by itself. Loss is possible, not certain, so you can't count on the watermark being there.

Claude Opus 4.6, Claude Sonnet 4.6, Claude Opus 4.5, Claude Sonnet 4.5, and Claude Opus 3 (model access on request) share this condition. If you need the watermark, remove `top_k` and omit the other two.